Anthropic's November 2025 guide "Using CLAUDE.md files: Customizing Claude Code for your codebase" gives the CLAUDE.md configuration file multiple purposes: providing architectural context, establishing workflows, and connecting Claude to development tools. It also sets a test for what belongs in the file: "Each addition should solve a real problem you have encountered, not theoretical concerns about what Claude might need."